**Telling a slow skill download from a server error in Claude for Microsoft 365**

A bootstrap endpoint can supply the Claude for Microsoft 365 add-in with admin-provisioned skills, and each skill file gets 15 seconds to download. If a download runs past that limit, the add-in's OpenTelemetry warning record `Bootstrap skill failed to load` carries a `reason` of `TimeoutError` or `AbortError`. A file server that answers with an error status produces a different value: the `reason` reads `http_error`, and an admin finds the status itself in `http_status` on the same record.